Pattern 3 of `system-prompt-design.md`, the validation agent template in Anthropic's plugin-dev toolkit for Claude Code, has four quality standards: all violations include specific locations, severity is clearly indicated, fix suggestions are provided, and there are no false positives. Its report opens with the verdict and splits the counted violations into Critical and Warnings.

```markdown
## Validation Result: [PASS/FAIL]

## Summary
[Overall assessment]

## Violations Found: [count]
### Critical ([count])
- [Location]: [Issue] - [Fix]

### Warnings ([count])
- [Location]: [Issue] - [Fix]

## Recommendations
[How to fix violations]
```